**Anthropic Python SDK: is there a `language` argument on `messages.create`, or how else do I fix the output language?**

The way to do it is a plain-language instruction in the `system` parameter, which holds the system prompt. This request to Claude Opus 5.6 sends an English question and asks for a French answer:

```python
client = anthropic.Anthropic()

message = client.messages.create(
    model="claude-opus-5-6",
    max_tokens=1024,
    system="Always respond in French, regardless of the language the user writes in.",
    messages=[{"role": "user", "content": "How do I reset my password?"}],
)

print(message.content)
```

The phrase "regardless of the language the user writes in" tells Claude to use French even though the user's message is in English. `print(message.content)` displays what came back. To target another language, change the language name in the `system` string.